One customer's script starts sending a flood of calls to the backend of a Zoom app that serves many accounts, and the on-call engineer wants a separate cap for each customer. The Zoom plugin's Marketplace Publishing & ISV Guide implements per-customer rate limiting with `express-rate-limit` and a `rate-limit-redis` store:

```javascript
const rateLimit = require('express-rate-limit');
const RedisStore = require('rate-limit-redis');

const apiLimiter = rateLimit({
  store: new RedisStore({
    client: redisClient,
    prefix: 'rl:'
  }),
  windowMs: 60 * 1000, // 1 minute
  max: 100, // 100 requests per minute per customer
  keyGenerator: (req) => {
    return req.headers['x-account-id'] || req.ip;
  }
});

app.use('/api/', apiLimiter);
```

The example allows 100 requests per one-minute window for each customer. Requests are counted by the `x-account-id` header, with `req.ip` as the fallback when the header is absent. The Redis store uses the prefix `rl:`, and the limiter applies to routes under `/api/`.